**Can I see SonarQube results from the terminal while working with Claude?**

Yes. The SonarQube plugin, made by SonarSource and listed in the Claude plugin marketplace, provides slash commands, which are commands you type starting with a "/" character. They give on-demand access to five kinds of information without leaving the terminal:

- quality gate status
- open issues
- coverage
- duplication metrics
- dependency risks

"On-demand" means you ask for the information when you want it. For example, typing `/sonarqube:quality-gate` checks your quality gates from the same terminal session in which you are working with Claude.